The `cache_control` setter on `MessageCreateParams` turns on prompt caching for a Claude API request as a whole. In the Rust SDK (crate `anthropic`, beta), calling `params.cache_control(CacheControl::ephemeral())` caches up to the last cacheable block of the request. This differs from calling `.cache_control(...)` on an individual block such as a `TextBlockParam`, which puts an explicit breakpoint on that particular block.

```rust
use anthropic::types::messages::CacheControl;

let params = params.cache_control(CacheControl::ephemeral());
let message = client.messages().create(&params).await?;
```